An engineer at a company that teaches cooking online is setting up the video library in the browser. She wants to know which settings it takes at startup and which one concerns high-definition video, since students need to see knife work clearly.

The web Zoom Video SDK client is initialized with `await client.init(language, dependentAssets, options)`. The Session Join Pattern example in the Zoom plugin, a partner-built Claude plugin in Anthropic's knowledge-work-plugins repository, passes `'en-US'`, `'Global'` and `{ patchJsMedia: true }`. The second argument, `dependentAssets`, can also be `'CDN'`, `'CN'` or a custom path. The example leaves `webrtc: true` commented out, with a note to enable it for HD video, so that is the line she uncomments.

```javascript
const config = {
  language: 'en-US',
  dependentAssets: 'Global',  // or 'CDN', 'CN', or custom path
  options: {
    patchJsMedia: true,
    // webrtc: true,  // Enable for HD video
  }
};

await client.init(config.language, config.dependentAssets, config.options);
```